Taking every tool away from an agent needs an explicit value, since a field omitted from an update is preserved. Claude Managed Agents (beta) accepts either an empty array or null. In the Python SDK, the null form looks like this:

```python
client.beta.agents.update(agent.id, tools=None)
```

Ruby passes `nil`, Java passes `Optional.empty()`, Rust passes `Nullable::Null`, and Go passes `param.NullSlice[[]anthropic.BetaAgentUpdateParamsToolUnion]()`. A non-empty array fully replaces the stored list too. These replace-or-clear rules cover the three array fields: `tools`, `mcp_servers` and `skills`.